**The `bound to a different conversation` error**

`bound to a different conversation` is text that can appear when Claude API requests to Claude Fable 5.1 fail. The fix is to keep the conversation history append-only: add new entries at the end and leave earlier turns unchanged. The same remedy applies whenever the harness, the code that runs the agent loop, edits earlier turns between requests. Such edits invalidate the thinking blocks that came after the changed content.